# Questions and Answers: Data Retained from Covered Models

Covered Models are the Claude models that Anthropic has designated for additional safeguards, such as Claude Fable 5.2 and Claude Mythos 5.2. The answers below describe the default handling of their usage data.

**What is retained, and for how long?**
Prompts and model completions are stored for no less than 30 days. Deletion afterward is automatic, except where the data is part of a safety investigation or where the law requires Anthropic to maintain it.

**How is the retained data reviewed?**
Review is automated by default. Safety systems built to flag harmful content assess what has been retained.

**What protects the data while Anthropic holds it?**
Anthropic's documented information security program covers retained data.

**What determines breach notification?**
Notification follows the organization's agreements with Anthropic together with Anthropic's Data Processing Addendum.

**Where is the use of inputs and outputs explained?**
Anthropic's Privacy Center describes how inputs, outputs and other information from commercial and consumer plans are used. It has a separate collection for each audience:

- Commercial Customers: https://privacy.claude.com/en/collections/10663361-commercial-customers
- Consumers: https://privacy.claude.com/en/collections/10663362-consumers

A company on a commercial plan reads the first collection, and an individual on a consumer plan reads the second.